Roles such as `tool` or `function`, which some other APIs reserve for tool use, have no part in how the Claude API handles tools. Other designs may also separate tool use from the rest of the conversation. The Claude API instead integrates tools directly into its ordinary `user` and `assistant` messages: a tool request is a `tool_use` content block in an `assistant` message, and the answer is a `tool_result` content block in a `user` message.